**Filtering on `claude_in_chrome` gives me fewer conversations than I expected. Could the rest be somewhere else in the Compliance API?**

They could. A Claude in Chrome conversation can appear in any of three forms: a local session, a remote session, or a chat. The `product_surface` value `claude_in_chrome` belongs to the local session endpoints (`/v1/compliance/apps/sessions/local`) and covers the classic side panel and scheduled shortcuts running on the user's machine. For a fuller picture, also check the remote session endpoints (`/v1/compliance/apps/sessions/remote`) and the chat endpoints. One Compliance Access Key with `read:compliance_user_data` works for all three. The session endpoints require a Claude Enterprise organization, and Claude in Chrome coverage is in beta.